# Decision Guide: Does Amazon Bedrock Fit the Way You Want to Use Claude?

Amazon Bedrock is a service that offers Anthropic's Claude models alongside other foundation models. The questions below match common needs to what the service provides.

**Does your team already work with AWS?**
If so, that experience carries over. With Amazon Bedrock, developers securely integrate generative AI capabilities into their applications, and deploy them, by means of the AWS services they already know.

**Do you want to avoid running infrastructure?**
Because Amazon Bedrock is serverless, there is no infrastructure for you to look after.

**Does Claude need to reflect your own data?**
Amazon Bedrock supports private customization of Claude models with data you supply. Fine-tuning and Retrieval Augmented Generation (RAG) are two of the techniques available for this.

**Should the application do work in company systems as well as produce text?**
Agents cover that need. On Amazon Bedrock you can build agents that carry out tasks by drawing on your enterprise systems and data sources.

| Your need | What Amazon Bedrock offers |
|---|---|
| Stay with familiar tooling | Secure integration and deployment through AWS services |
| No infrastructure management | A serverless service |
| Claude adapted to your data | Private customization, such as fine-tuning or RAG |
| Tasks executed in business systems | Agents that use enterprise systems and data sources |

Each "yes" points to a capability that the service provides, and the table shows which one to look at first.